Hired to build a management page for a marketing team, Jonas plans five buttons for the capabilities the team registers with Claude Platform: add, view, show all, edit and remove. Four of them map cleanly to SDK calls, and one does not.

These items are skills, and the Anthropic TypeScript SDK manages them in beta through `client.beta.skills`. `create({ ...params })` sends POST /v1/skills and `retrieve(skillID, { ...params })` sends GET /v1/skills/{skill_id}, each returning a `BetaSkill`. `list({ ...params })` sends GET /v1/skills and returns `BetaSkillsPageCursor`. `delete(skillID, { ...params })` sends DELETE /v1/skills/{skill_id} and returns `BetaDeletedSkill`.

```ts
const skill = await client.beta.skills.retrieve(skillID, { ...params });
const skills = await client.beta.skills.list({ ...params });
```

The missing piece is the edit button, because `client.beta.skills` has no update method. The nested `client.beta.skills.versions` resource does have a `create(skillID, { ...params })` method for adding a version.